**What can restart the prompt cache mid-conversation?**

*I assumed the Claude API cache only cares about my system prompt text. My agent leaves that alone but swaps tools between turns and tidies up old messages. Safe?*

No, the cache depends on more than the system prompt. A change to the model, to the tools or to a request setting can restart it, and so can an edit to anything already sent in the conversation. After a restart, content has to be processed again instead of being read from the cache. Both of your agent's habits carry that risk.

To keep cache hits, hold the configuration steady for the whole conversation and keep the history append-only: add new messages at the end and leave earlier ones untouched. Make edits to `system` or `tools` between conversations.